**Q: I'm meeting stakeholders about campaign feasibility next week, and someone always asks "what if we aimed higher?" A static slide of my gift pyramid won't answer that. Any way to show it live?**

Ask Claude to turn the pyramid into an artifact. In the Claude app, the gift pyramid starts as an inline visual showing gifts and qualified prospects per tier, with a slider for the campaign goal. The artifact version is the one to bring into a live feasibility conversation: you drag the goal while stakeholders watch the prospect requirements move. When someone proposes a bigger number, slide to it and let the room see how many qualified prospects each tier would then need.